One project's code may run in several places, and each place points to its own way of authenticating to the Claude API. In a CI pipeline, or on a server with an identity provider, the method is Workload Identity Federation. On the developer's own computer it is a CLI sign-in with `ant auth login`. Outside those settings, other methods apply, such as a Developer API key or App Attest for an iOS or macOS app. When Claude is accessed on a cloud platform, the credentials are those of the platform itself.